Writing "privileged" on a document and sending it along before an attorney has looked at it does not confer privilege, and it can hurt the sender should the dispute become contested. That warning is addressed to non-lawyers who are not registered patent agents by `/ip-legal:cease-desist`, a skill in Anthropic's claude-for-legal ip-legal plugin. For them, the cease-and-desist triage memo carries the heading "CONFIDENTIAL — NOT PRIVILEGED", pending review by a licensed attorney, with instructions to keep it inside the legal review chain and let counsel mark it.